**`zoom` and its `region` parameter**

The `region` input of `zoom`, a member (single action) of the Claude API toolset `computer_toolset_20260801`, has the form `[x0, y0, x1, y1]`: the top-left corner followed by the bottom-right corner. Your application captures just that area at full resolution and returns an image scaled to fit within its usual screenshot dimensions, aspect ratio preserved. Claude can then read small text or dense UI that a downscaled screenshot blurs.

```json
{ "name": "zoom", "toolset_name": "computer", "input": { "region": [100, 200, 400, 350] } }
```

All members start enabled, `zoom` among them. Where zoom images can't be produced, withhold it with `configs` rather than returning errors.